**Change request: move file checks on claude.ai to enforcement**

**System.** Inference hooks for a Claude Enterprise organization. File checks, which are in beta, send details of covered claude.ai uploads to our AI security server.

**Target state.** **Check files** and **Enforce verdicts** on, with shadow mode no longer in effect.

**Expected flow for a covered upload inside the rollout percentage.** A member attaches a file. Anthropic checks the size limit, reads the sensitivity labels and sends our server a file frame while the upload waits. Our server returns a verdict, and the file either proceeds or is refused.

**Data sent to us.** The file frame is the request for a file check. It carries the file's metadata and sensitivity labels; the member's ID, email address and group names, each when available; the app used; and the conversation ID if the app sends one. The file's content is added only if **Send file content** is on.

**Shared dependencies.** No second endpoint or secret is involved. File checks reuse the endpoint, signing secret and **Failure handling** setting of prompt checks, so a change to **Failure handling** affects both. Shadow mode, the rollout percentage and **Limit by role** also apply to file checks.

**Oversized files.** A covered file over our size limit generates no file frame, so our server has no verdict to give on it. Anthropic refuses it by default, but not in shadow mode, outside the rollout percentage, or under **Allow with no check**. Members whose large files went through in shadow mode may now see refusals.

**No impact.** Zero data retention and customer-managed keys don't change how file checks work.